**Our TV-remote-style idea: the mobile app shows a spinner and asks our API every two seconds whether Sign in with Claude succeeded. The API validates `state`, so we're safe, right?**

You aren't. `state` is the value that ties a callback to a request, and a match doesn't show who approved. An attacker can start a sign-in, send its link to a victim, and be signed in as the victim once they approve, with `state` matching throughout.

For a waiting desktop, CLI or mobile app, Sign in with Claude (beta) must complete on the device that started it. The app creates and stores `state`, `nonce` and the code verifier, opens the authorization URL in a browser, receives the callback itself, and checks `state` and `iss` (the issuer) there.